The same contract term can be acceptable for a company on one side of a deal and a hard no on the other side. An approver therefore needs to be told which playbook a term was measured against. For that reason the drafted approval request states the side, and the term is checked under either `### Purchasing-side playbook` or `### Sales-side playbook`, whichever matches. Claude follows this procedure under the escalation-flagger skill in Anthropic's commercial-legal plugin (anthropics/claude-for-legal).